`production_work_orders` is an anchor tab in the consolidated dataset of the claude-for-manufacturing plugin, with one row per production work order. It holds part, qty ordered, due date and status. From contract version 5 it also holds the sales order the job is built for, in `sales_order` / `sales_order_verbatim`, null where the originating system holds no link. From version 6 it carries closed-job cost where the ERP holds it: `actual_material_cost`, `actual_labor_cost`, `actual_burden_cost` and `actual_subcontract_cost` (each with `currency`), plus `qty_completed`, `closed_date` and `revision`, all nullable.